`user-management` is the Wflow plugin skill that lets Claude manage users and roles in wflow.com via the wflow MCP. It handles user onboarding, which can be done manually or by a template user, and also across multiple organizations. For roles, it covers creating, editing and auditing a role. Delegation is part of the skill as well.